# Deleting group-level settings in the Claude Code Managed Settings API

An RBAC Group, identified by an ID that starts with `rbac_group_`, can have its own Claude Code managed settings. The operation that removes them is Delete RBAC Group Claude Code Managed Settings, reached at `DELETE /v1/organizations/claude_code/managed_settings/rbac_groups/{rbac_group_id}`. It is part of the Claude Code Managed Settings API, which is a beta and is available to Claude Enterprise organizations alone.

The operation changes two things. It deletes the group's Claude Code managed settings, and it also removes the group from `rbac_group_order`. Because this is a write, it requires an organization-level Admin API key whose scopes include `write:claude_code_managed_settings`. The request must also send the beta header `anthropic-beta: ce-claude-code-managed-settings-2026-10-06`, and it returns `404` if the header is absent or the organization is not enabled for the beta.

When the delete succeeds, the API replies with HTTP 200 and a `BetaDeletedClaudeCodeRBACGroupManagedSettings` object. Its `type` is fixed at `claude_code_rbac_group_managed_settings_deleted`, and its other field is `rbac_group_id`.

Four error codes are specific to the operation. Two of them use HTTP status 400: `cmek_key_disabled` and `settings_history_limit_exceeded`. The code `sandbox_egress_restricted` comes with HTTP status 403. The fourth, `rbac_group_managed_settings_not_found`, comes with HTTP status 404 and is the answer when the group has no Claude Code managed settings to delete.